A mitochondrial percentage cutoff of 5-8% can be used for blood, while brain tissue and neurons may call for 10-15%. The first range is the more stringent one and the second is the higher allowance. Tumor samples get no specific number, but their biological variation means that more permissive thresholds are often needed. These adjustments by tissue for single-cell RNA-seq quality control are taken from the scverse guidelines in the single-cell-rna-qc skill, which Anthropic distributes in the bio-research plugin of its knowledge-work-plugins repository.